**The reset when `--worktree` reopens a worktree**

When `--worktree` reopens an existing worktree (a separate checkout), Claude Code keeps its old tip or resets it to the repository's default branch. The reset requires `worktree.baseRef` at its default `"fresh"` and all of these:

- The sandbox isn't restricting writes in the session, and neither checkout's `.claude` settings files enable it.
- Git reports nothing uncommitted or untracked; gitignored files don't count.
- The branch is still the one Claude Code created.
- There are no own commits, or the remote branch is deleted and non-merge commits are on the default branch.

Other cases also skip it, such as unverifiable state or a pull or merge request name.